The filters `claude_project_ids[]` and `tags[claude_project][...]` narrow a Usage and Cost Analytics API report (beta header `analytics-usage-cost-2026-08-24`) to chosen projects or tag values without triggering the limits on grouping by project or project tag. Those limits begin only when the request groups by project, by project tag, or by both. One caution applies to the tag filter: its keys and values are part of the URL, so request logs can show them.

```
claude_project_ids[]=claude_proj_...
tags[claude_project][cost_code][]=CC-4410
```